While reading an Agent Skill before enterprise deployment, a reviewer notices a `../` path, a broad glob pattern and an instruction for Claude to use bash. The first two might reach unintended data, as might any path outside the Skill directory, so they fall under filesystem access scope. The bash instruction belongs to tool calls, along with file operations and other tools, and calls for a look at which operations get performed. These are the only two Medium-concern indicators in the risk tier assessment.